Few people are finding the Claude Code slash command that Oren, a data analyst, published, and its output looks unlike the rest of his plugin.

Two Marketplace Success principles in `marketplace-considerations.md`, part of the plugin-dev plugin's command-development skill (anthropics/claude-plugins-official), address these complaints. A command is discoverable when it has a clear name, a good description and searchable keywords. It is professional when it has polished presentation and consistent branding.

For branding, the file gives a template that Oren can fill in:

```markdown
---
description: Branded command
---

# ✨ Command Name

Part of the [Plugin Name] suite

[Command functionality...]
```

That template goes on to add a "Need Help?" list and a version line. The file's polish details include aligning output columns neatly, using symbols consistently, formatting numbers with thousands separators and confirming successful operations.